**When Claude Desktop asks users to trust a `bootstrapUrl`**

How a `bootstrapUrl` was set decided whether users saw a prompt in Claude Desktop v2.37337.1 (released 2026-10-13), as long as the current trust key was unset. A URL from device management was trusted with no per-user question, and on Windows that meant machine policy only. Every other `bootstrapUrl` asked each user. The current key is `trustBootstrapDelivery`; the former name, `trustBootstrapLocalExec`, was no longer recognized.